**"The path to an AI-native SDLC" on test command duration**

Among its steps for preparing a codebase for agents, Anthropic's article "The path to an AI-native SDLC" (December 17, 2026) tells teams to measure how long their test command takes. Tests are one of the deterministic checks that show agents whether their work is correct. If the command runs for more than about two minutes, the article advises finding a faster subset of tests for the area the team plans to change.